**The `input` object in `canUseTool`**

In the Claude Agent SDK, the `input` argument of the `canUseTool` approval callback (`can_use_tool` in Python) holds the parameters Claude is passing to a tool. Its fields depend on the tool. Common examples are:

| Tool | Input fields |
| - | - |
| `Bash` | `command`, `description`, `timeout` |
| `Write` | `file_path`, `content` |
| `Edit` | `file_path`, `old_string`, `new_string` |
| `Read` | `file_path`, `offset`, `limit` |

An application can display these values so the user can decide whether to allow or reject the action.